Finding a clinical trial through Claude can start from any of five criteria: the compound, the sponsor, the indication, the phase or the status. A researcher who wants the trials for a particular compound, or the trials of a particular sponsor, can look them up with AdisInsight, the connector in the Claude marketplace that draws on a pharmaceutical database powered by Springer Nature.